**Q: Checking the sign convention: in the LSEG plugin's `/macro-rates`, the swap spread is swap rate less government yield, correct?**

Correct. The `/macro-rates` command in the LSEG Financial Analytics Plugin defines it in that order:

```
swap spread = swap rate minus government yield
```

The command tells Claude to call the `ir_swap` tool in two stages, list and then price, at three tenors: 2Y, 5Y and 10Y. Claude is to compute the spread at each of those tenors, subtracting the government yield from the swap rate of the same maturity. With the three spreads in hand, the step ends with an instruction to assess financial conditions.